After three people left a game studio in one month, operations engineer Marta noticed that they were still in the studio's Anthropic organization. She wants a Go job that reads the current roster and takes out anyone who no longer works there.

Two methods of the beta `client.Beta.Organization.Users` service in the Anthropic Go SDK do the work. `List` accepts an `anthropic.BetaOrganizationUserListParams` value, calls GET /v1/organizations/users, and returns `*pagination.Page[anthropic.BetaOrganizationUser]`, a paginated result holding user records. `Remove` needs just the context and a user ID, with no params struct. It sends DELETE /v1/organizations/users/{user_id}, and its result is an `*anthropic.BetaOrganizationUserRemoveResponse` instead of a user record.

```go
// query is an anthropic.BetaOrganizationUserListParams
page, err := client.Beta.Organization.Users.List(ctx, query)

removed, err := client.Beta.Organization.Users.Remove(ctx, userID)
```